# Design note: advisor choice for a Sonnet main model in Claude Code

**Context.** We run Sonnet as the Claude Code main model for long refactors and want a second model, the advisor, for Claude to consult at decision points. The advisor is deprecated. For Claude subscriptions and Anthropic Console accounts it turns off on January 5, 2027 UTC (January 20, 2027 UTC for Enterprise organizations billed through AWS Marketplace).

**Options.**

1. *Opus advisor.* Sonnet does the routine work, while planning, ambiguous failures and completion checks go to Opus.
2. *Fable advisor.* We get Fable's guidance at decision points without running Fable throughout. This needs Fable access.
3. *Sonnet advisor.* This is the lower-cost second opinion, suited to catching routine oversights.

**Extra step for Fable.** Some plans bill Fable usage to usage credits, and a Fable advisor bills the same way. An account that requires the usage-credits consent must accept it first by running `/model fable` and choosing to continue on Fable. That step also saves Fable as the selected model, so after selecting Fable as the advisor we would set the main model back to Sonnet with `/model`.

**Validation.** The pairing is checked twice, by Claude Code before it sends a request and again by the API. Claude Code doesn't attach an advisor that ranks below the main model, and it says so in the `/advisor` output and in a notification. It also attaches nothing when it doesn't recognize the main model or the advisor model. Versions matter here: a Sonnet 5.5 or Sonnet 5.6 main model needs Opus 5 or later.

**Decision.** We use option 1 as the saved default:

```json
{
  "advisorModel": "opus"
}
```